**Lifecycle of a stdio MCP server in Claude Code**

A stdio MCP (Model Context Protocol) server passes through four stages, according to the plugin-dev mcp-integration reference. At startup, Claude Code spawns the process using the configured `command` and `args`. Communication then takes the form of JSON-RPC messages sent over stdin and stdout. The process keeps running for the entire Claude Code session, and at shutdown it is terminated when Claude Code exits.